**Q: What happens if I set `CLAUDE_CODE_SUBAGENT_MODEL_FORCE=1` but forget to set `CLAUDE_CODE_SUBAGENT_MODEL`?**

Your Claude Code subagents then run on the main conversation's model, since the force variable (v2.1.257 or later) makes Claude Code ignore `model` fields in subagent definitions.

The built-in Explore subagent is the exception and follows its own rule. Explore uses its parent conversation's model, but when the parent runs Fable, the result depends on your connection. With a Claude subscription, an Anthropic Console account, or an LLM gateway reached through `ANTHROPIC_BASE_URL`, Explore runs on the Opus model that the `opus` alias resolves to. On Amazon Bedrock, Google Cloud's Agent Platform, Microsoft Foundry, Claude Platform on AWS, or a Claude apps gateway, it stays on Fable.